# Decision guide: choosing the right tool when you automate a Claude Console organization

The Admin API exposes organization controls under `/v1/organizations`, and the Anthropic Python SDK wraps it as `client.beta.organization` from version 1.1.0. It isn't offered for individual accounts. These are common needs and what fits each one.

**You want two teams, or staging and production, tracked separately.** Create workspaces. A workspace divides API keys, spend limits, rate limits and usage reporting while everything stays in a single organization. One per team or one per environment is the usual arrangement.

**You want a script to mint API keys for each new workspace.** The Admin API can't do that, because the Claude Console is the only place where new keys are created. The key endpoints cover listing, renaming, deactivating and archiving, so use them for a scheduled audit.

**You want a CI job or backend service to have its own identity.** Use a service account, which is a non-human member of the organization. Like a person, it has an organization role and workspace roles. Credentials issued to it aren't tied to any employee's account.

**You need to pick an admin credential for the script.** Check whether it will touch service accounts.

| Credential | How to get it | Service account endpoints |
|---|---|---|
| OAuth token with the `org:admin` scope | `ant auth login --profile admin --scope org:admin` | Accepted |
| Admin API key (`sk-ant-admin01-...`) | Claude Console → Settings → Admin keys | Rejected |

Only organization admins can create either credential. A key audit runs with either one, while a script that provisions service accounts must use the OAuth token, loaded with `anthropic.Anthropic(profile="admin")`.